**A shorter server timeout in Resumable Messages**

The server timeout is one of the points at which the Claude API can pause a turn and return a resumption token under Resumable Messages (beta, header `resumption-2026-10-08`). The matching `stop_reason` is `server_timeout`. Shortening it makes the turn pause sooner, which is the recommended step when a request can't run for 60 minutes. A client that limits the time of a whole request should keep its own timeout at the server timeout or higher, so that it waits for the response.